**Can I batch six elicitation requests into a single `input_required` result for Claude chat?**

Stick to four. In a Claude chat conversation, one `input_required` result from a remote MCP server should carry no more than four elicitation requests, meaning the forms or links through which the server asks the person for input during a tool call. Send more, and Claude can cancel the extra requests or reject the result itself. This applies to Model Context Protocol specification version 2026-07-28.

For six requests, spread them over two rounds, such as four and then two. A round is one `input_required` result and the call answering it. That split stays within the chat limits of nine rounds and 10 requests per tool call.